An embedded website that loaded in an MCP App view during testing can end up blocked in Claude once the connector has a Community listing. Claude blocks embedded site origins for directory connectors with that kind of listing. The change in treatment comes from address matching: whenever a connector's server URL matches a listing in the Connectors Directory, Claude handles the connector as that directory connector.